**Help desk here. A Windows user on Claude Desktop on third-party (3P) says her saved environment variables don't reach Code sessions, and the built-in browser isn't saving site logins. Related?**

Both symptoms match secure storage being unavailable, which on Windows means DPAPI (Keychain on macOS, GNOME Keyring or KWallet on Linux). While it isn't available, Code sessions don't get the environment variables that the user saved in the app's settings. The exception is `CLAUDE_CONFIG_DIR`, which still comes through in Claude Desktop 20.24353.0 or later. On a Mac or on Windows, the built-in browser also keeps cookies and other website data only in memory during that time.

Have her restart the app before anything else, since a restart can bring secure storage back.